**Question:** In Java, the `programs.efs` value on one customer's user profile comes back as `Optional.empty()`. Is something broken?

**Answer:** That depends on whether your platform removed the customer's Enterprise Frontier Safeguards (EFS) eligibility mark. `Optional.empty()` is how the Java SDK represents a `null` value for `programs.efs`; Python and Rust show `None`, and Ruby shows `nil`.

If you removed the mark, an empty value is the expected result. If nobody on your side removed it, the empty value needs investigation: follow the troubleshooting procedure named "A customer has no status". The first step, then, is to find out whether the mark was removed for that customer, since the same value covers both situations.